After a merger, a fleet maintenance app has to reach Claude in three ways: one parent company uses the Google managed offering on Google Cloud, another team uses the Anthropic managed one, and the other parent uses Microsoft Foundry. The Rust developer wonders whether a single Google setting serves both Google cases.

In the Anthropic Rust SDK (in beta), each of the three has its own Cargo feature and its own module under `anthropic::platforms`:

- Claude Models on Google Cloud (Google managed): feature `vertex`, module `vertex`.
- Claude Models on Google Cloud (Anthropic managed): feature `google-cloud`, module `google_cloud`.
- Microsoft Foundry: feature `foundry`, module `foundry`.

The Anthropic managed feature name has a hyphen, while its module name has an underscore. Each feature is turned on with `cargo add anthropic --features <feature>`, for example `cargo add anthropic --features google-cloud`.